An HTTP 400 response to an attempt to deny a spend limit increase request in the Claude API is what comes back when that request has already been `approved`. Repeating a denial on a request that is already `denied` does not carry that consequence, because the operation is idempotent for that status. Both rules belong to Deny Spend Limit Increase Request, the beta organization API endpoint whose POST path ends in `/deny` and which exists to deny pending requests.